**A member sees no Microsoft 365 entry in Claude Desktop**

When an agency member using Claude for Government finds no **Microsoft 365** connector in Claude Desktop, the connector has not been switched on for them. Two values are required, a **Tenant ID** and a **Client ID**, and both must sit on a card that applies to that person. That card is the **Microsoft 365** card on the Config page. Complete it and restart Claude Desktop. Should nothing appear afterward, look up the member, because the lookup shows which level's card reaches them.